**After reg-feed-watcher flags something, where does it go next? Is any of it automatic?**

The skill, from the regulatory-legal plugin in Anthropic's claude-for-legal repository, defines three handoffs. First, for any item classed "always material" that likely affects a policy, Claude offers to run policy-diff, the skill that compares a regulation against your policies. That step is an offer to you. Second, if a diff finds a gap, gap-surfacer tracks it. Third, any NPRM (a proposed rule) classified above the "skip" level has its comment deadline logged to the comment-tracker. The logging happens automatically, on the condition that comment tracking is enabled in the plugin's configuration.